Fans using a sports chat assistant complain that it sometimes reports an old score from a live match page, even though the page shows the new score in a browser.

The likely cause is caching. The web fetch tool in the Claude Messages API, which retrieves content from URLs, caches results to improve performance and cut redundant requests. What it returns might therefore be older than the latest version at the URL. The cache is managed automatically, and its behavior may change over time.

To get fresh content, the developer sets `"use_cache": false` on the tool definition. The parameter defaults to `true` and requires `web_fetch_20260309` or later, including `web_fetch_20260318`.

```json
{
  "tools": [
    {
      "type": "web_fetch_20260309",
      "name": "web_fetch",
      "use_cache": false
    }
  ]
}
```

Bypassing the cache increases latency, so it suits rapidly changing pages or explicit requests for fresh content. Microsoft Foundry deployments hosted on Azure support only `web_fetch_20250910` and have no cache bypass.